**Worked example: which process may use an OpenShell 0.1.2 rule**

An NVIDIA OpenShell network rule lists endpoints and the binaries that may reach them. The openshell-policy reference in anthropics/claude-quickstarts tested how version 0.1.2 applies that list, using a rule that allowed only `/usr/bin/bash` to reach a host.

| How the connection was made | Result |
|---|---|
| bash itself | connected |
| curl as a child of bash | connected |
| curl as a grandchild, through `sh` | connected |
| curl run directly | denied |
| curl under `sh` alone | denied |
| curl after bash `exec`ed it | denied |

A process may use a rule's endpoints when it, or any ancestor, is a listed binary. Two similar commands land on opposite sides:

```
bash -c 'curl ...; true'
bash -c 'curl ...'
```

In the first, curl is bash's child and is logged as `ALLOWED /usr/bin/curl ... [policy:bash_only]`. In the second, bash execs the lone command instead of forking, and curl is denied. Policy denials on 0.1.2 fail fast with `curl: (7)`; they are not a 403 and not a hang.

The supervisor logs `require_binary_identity:true`, and that setting does not alter the ancestor behavior. Consequently the `claude_managed_agents` routes serve the agent's shell as well as `ant`. Containment proofs still hold, because both sides of a proof read `binaries` the same way.

An empty list is a separate case. OpenShell's prover takes a rule with no binaries to mean no program, so it proves inside any ceiling, while `openshell policy update` calls it "any binary". On a live sandbox it matched no program: curl and a copy of curl were both denied. Since that rests on `require_binary_identity`, the reference's `Enforced` answers `unsupported` for such a rule unless the boundary holds it too.